The `pptx` skill in Anthropic's anthropics/skills repository tells Claude never to add decorative color bars or accent stripes to PowerPoint slides. The ban covers header or footer bars spanning the slide width, vertical sidebar stripes down one edge of the slide, thin stripes along one edge of a card or content block, and single-side borders on rectangles. According to the skill, these read as AI-generated filler. For a card that needs to stand out, it recommends a subtle background tint, a drop shadow or an icon.